Commuters use a ferry assistant to ask whether the next crossing is delayed. Claude reads the operator's status page, which changes quickly, and the developer wants the current content instead of a stored copy.

The web fetch tool on the Claude API, the server-side tool that retrieves page content, has a fetch cache. Versions `web_fetch_20260309` and later accept `use_cache: false` to bypass that cache, and `web_fetch_20260318` is one such version. The option is meant for only two cases: the user asks for fresh content, or the page changes quickly. A live status page matches the second case. A commuter who asks for the very latest notice matches the first. For a stable page, such as the history of the ferry line, the assistant should leave the option out and keep the cache in use.